An integration developer, Aisha, built a team chat notice that prints "old value, new value" whenever her company's Google Cloud project settings for Claude change. It crashed the first time a region was configured from scratch.

Her notice reads the `platform_google_managed_project_data_controls_updated` activity from the Claude Compliance API feed, `GET /v1/compliance/activities`. Each entry in its `updates` array has four fields:

- `type`: the setting that changed, one of `"cmek_external_key_id"`, `"storage_bucket"` or `"unspecified"`.
- `region`: the region code the setting applies to, for example `us`.
- `current_value`: the value immediately after the change, absent when the region has no value.
- `previous_value`: the value immediately before the change, absent when the region had no value.

Both value fields are optional and nullable. A region with no earlier setting has no `previous_value`, which explains the crash, so Aisha prints "none" for a missing or `null` value.